**Featured connectors switched individually in Claude Science**

An organization can turn specific featured connectors on or off for members of the standalone Claude Science desktop app, and each direction has its own list of connector ids. The Claude API reports edits to either list through `GET /v1/compliance/activities`, in a `ClaudeOrganizationSettingsUpdated` activity's `updates`. The list before the edit is `previous_value` and the list after it is `current_value`; treat null and `[]` alike, as no connectors. Edits to the turned-on list use the `type` `claude_science_featured_connectors_enabled_list_changed`, and edits to the turned-off list use `claude_science_featured_connectors_disabled_list_changed`.